**What programmatic tool calling adds to context and to usage**

Programmatic tool calling routes each tool result to Claude's running code rather than to the model. On the Claude API (code execution tool `code_execution_20260120` or later), those results stay out of Claude's context and are excluded from input/output token usage. The final code execution result does enter the context, for example:

```json
{
  "type": "code_execution_result",
  "stdout": "Analysis complete. Top 5 customers identified from 847 total records.",
  "stderr": "",
  "return_code": 0,
  "content": []
}
```

Only that final result and Claude's response are counted.